A developer setting up her editor to work on the Anthropic SDK for Ruby wants two conveniences: jumping from a method call to the place where it is defined, and getting suggestions as she types. She asks which editor tool gives her both.

By the assessment in CONTRIBUTING.md of anthropics/anthropic-sdk-ruby, each of two tools is good at one of them. Ruby LSP has "quite good support for go to definition, but not auto-completion." Solargraph has "quite good support for auto-completion, but not go to definition."

The file also says that each can be installed alongside the other. She can therefore install both, relying on Ruby LSP for jumping to definitions and on Solargraph for completions.